IDC Quanta, a Claude marketplace plugin, includes technology sourcing, which its listing presents as help choosing a technology. Four pieces of that help are named: requirements, a scored vendor shortlist, an RFP (request for proposal), and negotiation preparation. This sourcing work sits beside the plugin's market intelligence features, and users must hold an IDC subscription.